Dmitri Sokolov is building an internal dashboard for a game studio and wants a small label beside each add-on collection showing where it comes from. To write the labels, he needs the complete set of values his code might meet.

In the Claude API's Plugin Marketplaces endpoints, which deal with the marketplaces that Plugins live in, the type that lists these values is `PluginMarketplaceSource`. It takes one of five strings:

```
"directory"
"github"
"gitlab"
"manual"
"public_git"
```

Dmitri writes one label for each of the five. He keeps `"github"`, `"gitlab"` and `"public_git"` apart, since they are three distinct values and not spellings of one Git option. The remaining two are `"directory"` and `"manual"`. All five are lowercase, and `"public_git"` is the only one with an underscore, so his string comparisons use exactly these forms.